**Why does Claude Code warn about and ignore the `"type": "sdk"` server in my `.mcp.json`?**

Since Claude Code 2.1.274, MCP (Model Context Protocol) entries with this type are skipped with a warning:

```json
"type": "sdk"
```

The rule covers four places: `.mcp.json`, settings, plugins and agent files. The reason is that such an entry stands for an in-process server, and only an SDK host application can register one of those. A configuration file has no way to do it, so moving the entry from `.mcp.json` into settings, a plugin or an agent file won't help. The server has to be registered by the SDK host application.